Which Claude Artifacts tools a person can get depends on their Claude plan. Every plan, Free included, comes with three of them: Claude Docs, Claude Slides and Claude Design. Paid plans also have a beta tool, Claude Dashboards. On Team and Enterprise plans there is a second beta, which is Claude Motion.